The write-spec skill in Anthropic's product-management plugin refers to connected tools by three placeholders. From ~~project tracker it pulls related tickets, epics or features, existing requirements or acceptance criteria, and dependencies. From ~~knowledge base it draws research documents, prior specs, design docs, user research findings, meeting notes and decision records. From ~~design it takes mockups, wireframes, design explorations and design system components. Each applies only when that tool is connected. Otherwise the skill tells Claude to work entirely from what the user provides and not to ask the user to connect tools.